MCP App widget instances in Claude are separate iframes. An MCP App is an interactive widget that an MCP server's tool renders inside the conversation, and Claude mounts a new iframe for it each time it calls that tool. No host API unmounts the earlier instances when a newer one appears. By default, then, a conversation in which Claude calls the same tool three times keeps several live copies of the same widget.